Advolve, a digital marketing automation company that uses Claude, began by generating static creative assets and copywriting, according to co-founder João Sobreira. He told Anthropic that the company built an end-to-end system of AI agents for this work. The agents generate and evaluate each layer of an asset, namely the background, art, fonts and copywriting, and they do so based on data from successful past ads.